**I saw something called alphaXiv while browsing add-ons for Claude. What is it for?**

alphaXiv is a listing in the Claude marketplace, found at claude.com/marketplace/plugins/alphaxiv, and it is aimed at work with research papers. Its one-line description reads "Fast search and full-text access over arXiv pre-prints," which names its two jobs: finding papers in the arXiv collection quickly, and reaching the complete text of those papers. The listing page carries an "Add to Claude" button, which opens in a new tab, for adding alphaXiv to Claude.